A workforce planner at a bike-sharing company asks an engineer to manage the set of agent states through code. The engineer searches Zoom's endpoint list for a path containing the word "agent" plus "status" and finds nothing that fits.

The group name and the path differ. In the Zoom Contact Center API, the tag called Agent Statuses has 5 operations, and all of them use `system_statuses` in the path. The Zoom plugin, a partner-built Claude plugin in Anthropic's knowledge-work-plugins repository, lists them in its Contact Center reference:

```
GET    /contact_center/system_statuses              listSystemStatus
POST   /contact_center/system_statuses              createSystemStatus
GET    /contact_center/system_statuses/{statusId}   getAStatus
PATCH  /contact_center/system_statuses/{statusId}   updateSystemStatus
DELETE /contact_center/system_statuses/{statusId}   deleteSystemStatus
```

GET on the collection path lists system statuses and POST creates one. To get, update or delete a particular status, the engineer adds its `{statusId}` and uses GET, PATCH or DELETE.